**I'm new to the Claude API and keep seeing a `signature` on thinking blocks from Claude Fable 5.1. What does it keep track of?**

On models with preserved thinking, Claude Fable 5.1 among them, the `signature` of each `thinking` block records where that block came from. It covers two things. The first is the model that produced the block. The second is the conversation that produced it, which has three parts: the top-level `system` prompt, the set of `tools`, and every message that came before the block. This record is what the API checks when you send the transcript back, so a change to any of those three conversation parts affects whether the block is still valid.